**Approvers for a protected file in Claude Approvals**

A protected file is one that controls how pull requests are reviewed, such as `CODEOWNERS`. Who has to approve a change to it depends on the policy:

* A rule covers the file (it matches, is enforced, and has a `verdict`): at least one person with write access is required.
* No rule covers the file: the change can need one person, or nobody.
* The change is to a policy or classifier file in observe mode: it can need one person.

The person that Claude Approvals asks for can be the pull request's author.